**Q: Was the Claude Fable launch video really edited with Claude Code?**

A: Yes, according to Thariq Shihipar, a member of technical staff at Anthropic. In "A field guide to Claude Fable 5: Finding your unknowns", dated July 6, 2026, he writes: "The launch video for Fable was edited end-to-end using Claude Code." He adds that video editing was a new domain for him and that he was by no means an expert. He presents the project as an example of how his patterns for discovering unknowns come together, and he says he started from what he did know.